# Comparing the Three Raw Audio Callbacks in the Zoom Video SDK for Windows

An application built on the Zoom Video SDK for Windows receives raw PCM audio (uncompressed samples) through `IZoomVideoSDKDelegate`, the delegate interface whose callbacks the application overrides. The Zoom plugin in Anthropic's knowledge-work-plugins repository includes a raw audio capture guide that describes three audio callbacks on this interface. Each hands over an `AudioRawData*`, and they differ in whose sound it carries.

| Callback | Parameters | What it carries | The guide's note |
|---|---|---|---|
| `onMixedAudioRawDataReceived` | `AudioRawData* data` | All participants mixed together | Best for recording an entire session |
| `onOneWayAudioRawDataReceived` | `AudioRawData* data, IZoomVideoSDKUser* user` | One specific user | Best for transcription per speaker; requires special setup |
| `onSharedAudioRawDataReceived` | `AudioRawData* data` | Shared content from a screen share | Separate from participant audio |

The mixed callback produces one combined stream. Its signature has no user parameter, and the guide recommends it when the goal is a recording of the whole session.

Only the one-way callback takes a second argument, the `IZoomVideoSDKUser*` that identifies whose audio has arrived. The guide points to it for transcribing each speaker on their own, with the caveat that per-user audio needs special setup.

Screen share sound has its own path. Audio from shared content arrives through `onSharedAudioRawDataReceived`, kept apart from the audio of the participants.

```cpp
void onMixedAudioRawDataReceived(AudioRawData* data) override {
    // All participants mixed together
}

void onOneWayAudioRawDataReceived(AudioRawData* data,
                                   IZoomVideoSDKUser* user) override {
    // Audio from specific user
}

void onSharedAudioRawDataReceived(AudioRawData* data) override {
    // Audio from shared content
}
```